Tomás, a graduate student on a small budget, starts grading his document question-answering notebook and watches the progress bar crawl. He wonders whether something is broken and how many tokens he is spending.

Slow progress is normal for the end-to-end evaluation in the Claude Cookbook guide "Retrieval augmented generation" (July 2, 2024), in which a judge model grades every generated answer. The recorded run, with Claude 3 Haiku generating and Claude 3.5 Sonnet judging, covered 100 questions at roughly 4 to 6 seconds each. It printed a running accuracy at checkpoints:

```
Processed 90/100 questions. Current Accuracy: 0.8000
```

The guide's evaluations mirror a production system, and it warns that they take a while. A full run may also hit rate limits, depending on usage tier. Because Tomás wants to conserve tokens, he can follow the guide's suggestion and skip the full end-to-end evaluation.